**`partner_tenant_id` on `mcp_server_managed_auth_updated`**

`partner_tenant_id` is the organization's tenant ID at the connected service behind an MCP server, as of after a settings change. An administrator sets it in the Tenant ID field of the server's enterprise managed authorization (auto-connect) setup, and the Claude Compliance API (`GET /v1/compliance/activities`) reports it on the `mcp_server_managed_auth_updated` activity. With Claude-issued auth (`managed_auth_mode` "claude"), it is included in identity assertions so the connected service can route them to the organization's tenant. The value is null when none is set, which is always the case in other modes.